Subject lines for a marketing email tool are simple, so its developer switched reasoning off for them. After an upgrade to Claude Sonnet 5.6, the Claude API returns a 400 with this message:

```
"thinking.type.disabled" is not supported for this model
```

On Claude Opus 5.6, Claude Sonnet 5.6 and Claude Opus 5.5, both `thinking: {type: "disabled"}` and `budget_tokens` trigger this error. The developer should omit `thinking` and set how deeply the model thinks through `output_config.effort`. Effort defaults to `medium` on these three models, and it can be stated explicitly:

```json
{"output_config": {"effort": "medium"}}
```

Replacing the disabled setting with a small `budget_tokens` value would not help, because that field fails with a 400 too. Effort is the control for depth on these models.